`computer_toolset_20260801` is the toolset that Claude Opus 5.5 needs for computer use, the capability in which the model operates a computer through tools, on the Claude API and Google Cloud. The identifier is written exactly as follows:

```text
computer_toolset_20260801
```

Anthropic states this requirement for those two platforms, out of the five on which Opus 5.5 is available.